**Q: I noticed that `docket-watcher` flags its uncertain deadlines. I take it those flags are only a floor, and we still need to review the unflagged ones?**

Yes, that reading matches the README for the `docket-watcher` template in Anthropic's anthropics/claude-for-legal repository, which says to treat the flagging as "the minimum — not the ceiling — of human review."

The flagging works in three ways. Every deadline the agent produces carries two fields, `confidence` and `needs_verification`. The report segregates low-confidence entries from the rest. It also stamps a verification callout on anything not derived from an unambiguous federal rule.

A deadline without a callout still needs review. The README requires a licensed attorney to verify every computed deadline before it is docketed, noting that judges override defaults by individual order and that local rules change.